One engineer merged 600 AI-written pull requests (proposed code changes) over six months, and only a single revert, or undoing of a change, followed. That example comes from Stripe, which by its CEO's account runs at five and a half nines of reliability while wanting to develop and launch new products and features extremely quickly. The CEO, Patrick Collison, expects AI to improve the quality of Stripe's code. He said so on Office Hours with Boris Cherny, an interview series on claude.com.